"Lunch for twelve, half vegetarian" keeps turning into six meals in an office catering order tool. The developer has reworded the instructions four times by guesswork, without knowing which phrase Claude takes the wrong way.

The Claude API can return a summary of Claude's thinking, the reasoning it does before answering. Send the failing request again with `display` set to `"summarized"` in the `thinking` field, then read the text in the `thinking` blocks to see where Claude misread the prompt. That spot is the wording to fix.

Setting `display` matters because many models default to `"omitted"`, which returns thinking blocks with a signature and no text. Even with `"summarized"`, Claude Opus 5.6 and Claude Sonnet 5.6 can still return an empty block. In that case, check the stop reason to see whether a refusal or the output limit cut the reasoning off.